A museum's digital team has moved its exhibit research helper from the Messages API to Managed Agents. The old code carried a field that made repeated prompt text cheaper, and a developer reviewing the migration worries that the saving was dropped, since nothing in the new setup switches it on.

Nothing was lost. The feature is prompt caching, which reuses an already processed prompt prefix, and the two products handle it differently. In the Messages API it is opt-in: a request must include `cache_control`, either at its top level or on individual blocks. In Managed Agents it is always on. Cache entries there use a 5-minute lifetime by default. To confirm that caching is happening, the developer can look at the session's usage, where cache reads and writes show up. Any calls the team still makes through the Messages API need `cache_control` as before.